Yuki is writing a small parser that summarizes, for each Claude Code access policy, how much of the company's GitHub it reaches. She needs to know which cases her `switch` statement must cover and whether a policy can still be given every repository at once.

Her input is the Compliance API activity `ccr_agent_proxy_profile_created`, from GET `/v1/compliance/activities`, which records the creation of an agent proxy profile (a reusable bundle of access policy). Each entry of its `github_access` array covers one GitHub App installation and has an `access_mode` with three possible values:

- "none" grants no access.
- "list" grants exactly the repositories in `repos`, plus those in `read_only_repo_ids` for reading only.
- "all" is a legacy value for policies created before per-repository grants were required.

"all" can no longer be assigned. Yuki still keeps a branch for it, and under "list" she reads both lists.